The openshell-policy design in anthropics/claude-quickstarts admits three things it does not stop for Claude Managed Agents sessions in NVIDIA OpenShell sandboxes. Nothing in it, not even a proof, prevents an agent from sending data out through a host it is allowed to reach. Nothing in it holds an agent that escapes the workload container; that boundary is OpenShell's and Docker's. And nothing stops an old signed ceiling, the file of maximum access, from being put back, which the design lists as an open point.